A platform engineer, Yuki, is setting up a hook in Claude Code that should fire when Claude uses the shell tool. She already has a permission rule for npm commands, so she is about to paste the same string into the hook's `matcher` field, the field that selects tools by name:

```text
Bash(npm run *)
```

That string belongs to a different syntax. The parenthesized `ToolName(specifier)` format is for permission rules, which go in places such as `permissions.allow`, `permissions.deny`, the `/permissions` interface and the `--allowedTools` flag. Hook `matcher` fields use bare tool names instead, so Yuki's matcher should read:

```text
Bash
```

The tool names themselves are the same exact strings in both contexts, such as `Bash`, `Edit`, `Write` or `WebFetch`. What differs is that the matcher carries no parentheses and no specifier after the name.